Canopy is a JIRA-like project management application specified in prompts/canopy/BUILD_PLAN.md, a file in Anthropic's GitHub repository anthropics/riv2025-long-horizon-coding-agent-demo. The repository was built for the AWS re:Invent 2025 demo and is now archived and no longer maintained. Apart from projects, the plan describes ten core data entities: issues, sprints, boards, users, labels, components, comments, an activity log, saved filters and custom fields. Each one is written out as a list of fields with types.